Mei wrote a Role that covers every namespaced resource `cma-dispatcher` uses, bound it to the dispatcher's ServiceAccount, and assumed she was done. The preflight RBAC check still does not pass. She runs the claim path (`-claim-mode sandbox_claim`), on which the dispatcher creates a SandboxClaim for each CMA session.

The missing piece lies outside the namespaced Role. On the claim path, a sandbox pod proves its identity with a projected service-account token, and the dispatcher verifies that token with a Kubernetes TokenReview. To do so it needs a ClusterRoleBinding to `system:auth-delegator` in addition to its Role. The preflight check tests, with SubjectAccessReviews, both that the ServiceAccount holds each required verb and that it may create TokenReviews.

Mei adds the binding for the dispatcher's ServiceAccount. On the direct path (`-claim-mode direct`) she would not need it, because pods there present a per-sandbox nonce and the RBAC check drops TokenReview.